**Handover memo: closing out the conference-planning agent's memory store**

To the engineer taking over:

Our planning agent runs on Claude Managed Agents and keeps venue and schedule notes in a memory store. We chose a store because its memory is scoped to the workspace and persists from one session to the next. Our launcher attaches it by including `{"type": "memory_store", "memory_store_id": ...}` in `resources[]` at session creation, and a session that starts without the entry cannot gain the store later. The store endpoints are beta and use `anthropic-beta: agent-memory-2026-07-22`.

The event is over, so the store has to be retired. Start by confirming that you have the right one: `GET /v1/memory_stores/{memory_store_id}` (GetMemoryStore) returns its details. Any change to the store record goes through UpdateMemoryStore, a `POST` to that identical path.

Two operations retire a store:

```http
POST   /v1/memory_stores/{memory_store_id}/archive
DELETE /v1/memory_stores/{memory_store_id}
```

The first is ArchiveMemoryStore and the second is DeleteMemoryStore. I recommend archiving, because next year's team wants to look through the notes, and API reads keep working on an archived store. So do deletes and redaction.

Before you archive, finish any last edits, because an archived store accepts no writes. Also remove the store's ID from the launcher, since new sessions can no longer attach it. Treat the step as final: there is no unarchive operation. Next year's agent will need a store of its own to write to.